**Q: My Claude Code mod increments a saved number with a `get` and then a `set` on `$.store`. Those two calls are safe together, right? I assumed the store locks the key in between.**

That assumption is wrong. `$.store` holds the values a Claude Code mod saves between sessions, and a `$.store.get` followed by a `$.store.set` isn't atomic. Local sessions on your machine that run your mod share that one store, so they can race.

Suppose `count` is 10. Session A reads 10, and session B reads 10 too. A adds one and writes 11. B then adds one to its own copy and also writes 11. The second write replaces the first, so two increments happened and only one survived.